"Which permissions should I tick?" asks the developer of a museum audio-guide app, who wants a nightly job to pull the cases that Anthropic sends her team. She expects a checklist of permissions when the credential is made.

None appears. On Claude Platform, access to the beta Safety Cases API comes from a Console Admin API key, which an organization admin creates once the Compliance API is turned on. There are no scopes to select.

The access is automatic: while the Safety Cases API is available to the organization, every Console Admin API key created gets it, including a key that a colleague makes for some unrelated task. So the museum team should limit who can create these keys and who holds them, and delete any Console Admin API keys that it doesn't need.